# Decision guide: matching a checking habit to the weak spot

In the Anthropic Education Report "How people check Claude's work" (2026-09-10), Claude Academy participants rated their own confidence in three discernment skills on a 5-point scale. Discernment here concerns the accuracy and relevance of what an AI produces. Among 95 survey respondents the means were:

- Knowing when to verify: 3.9
- Judging correctness: 3.7
- Judging completeness: 3.5

These were experienced people. Daily use was reported by 63 of the 95, and 62 had worked with AI tools for six months or more, so the challenges of newer users are underrepresented. The pattern agrees with the interview findings on barriers: participants broadly knew that a check was called for, and the difficulty lay in carrying it out beyond their own expertise.

The report's toolkit offers habits that can be chosen by situation.

**If the subject lies outside your field,** build a panel of experts. Know whom you would call for a second read, and reach out before you ship.

**If you cannot tell whether claims are correct,** ask Claude for source grounding: an exact quoted passage with a link or page number for each factual claim, and the label "unsourced" for anything from general knowledge.

**If you work in Claude Code and worry about gaps,** use adversarial review, in which a fresh subagent that did not build the output checks it, for example against a plan's requirements.

**If you want prompts to pause and check,** install Anthropic's discernment-nudge skill, which detects complex tasks and has Claude suggest further validation. Evidence that such pauses increase discernment is directional, from tests with a few enterprises.